An IT administrator at a furniture manufacturer has filled in both address fields to link Claude to the company's OAuth server, but the button to continue is disabled.

In Claude Tag's **Connect an authorization server** dialog, **Register server** stays disabled until he selects the checkbox **This authorization server checks that each token's subject belongs to your organization**. The checkbox is his confirmation that the server makes the subject check, rejecting identity tokens from other organizations. A server that doesn't make this check must not be connected, so he should confirm with whoever runs it first.

After he clicks **Register server**, the token's audience (the **Issuer URL** value, or the token endpoint if that field was empty) is registered as a gateway with the connection check marked **Skipped**, because that check doesn't run for token endpoints. Connecting requires an organization Owner or an admin with full Claude Tag management permission.